**Q: I'm nervous about letting Claude Code loose on a repo that my whole team works in. Can I see what it intends to change before it edits anything?**

Yes, use plan mode. In Claude Code, press Shift+Tab until you see "plan". In that mode, Claude Code lays out exactly which files will be touched before any edit is made, so you know the scope of the change ahead of time.

That preview is the reason plan mode is reassuring on shared code. If you are encouraging colleagues to try Claude Code, the Claude Code champion kit lists this as a technique worth posting about: say that plan mode (Shift+Tab) shows the affected files first, and that this is why you're comfortable using it on code others depend on.